Dmitri's Windows recorder sometimes runs the Zoom meeting itself and sometimes joins someone else's, so it must behave differently in each case. According to the Windows local recording guide in the Zoom plugin (anthropics/knowledge-work-plugins), a participant who is not the host needs to request recording permission. The guide's `onInMeeting` function branches on that role.

```cpp
IUserInfo* myInfo = g_participantsController->GetMySelfUser();
if (myInfo && myInfo->IsHost()) {
    attemptToStartRecording();
} else {
    if (!canStartRecording()) {
        // Wait for onRecordPrivilegeChanged callback
    }
}
```

`GetMySelfUser()` on the participants controller returns the app's own `IUserInfo`, and `IsHost()` reports the role. A host can record directly through `attemptToStartRecording()`. A non-host calls `canStartRecording()`, the permission check that asks the host when permission is missing. If that check fails, the app waits for `onRecordPrivilegeChanged`, the Meeting SDK listener callback that signals a gained or lost recording privilege.